**Q: I care about cache hits and extended agent runs with thinking. Why keep stale turn-scoped reminders in `messages` at all?**

Keeping them means that the earlier messages never change, which has two benefits. The prompt cache keeps matching. On models with preserved thinking, the thinking blocks that come after a reminder also stay valid. On those models, dropping or rebuilding a cleared reminder makes every later thinking block fail the prefix check, and the request can get a 400 error. A turn-scoped reminder (`role: "system"` with `clear_at: "next_user_message"`) costs no input tokens once a later user message clears it, so leaving it is free. The feature is a Claude Messages API beta that requires the header `mid-conversation-system-clear-at-2026-08-21`.